**My retry after a refusal on the beta Claude Messages API came back `not_applied` with `variant_fields_present`. If I fix it, do I get refunded for that retry?**

Not for that one. The retry that was already served has been billed at normal price, and nothing redeems retroactively. The `fallback_credit_token`, the refusal's code for refunding the cache-miss cost on the fallback model, may still be usable, though.

Read `remove_to_redeem` in `usage.fallback_credit.status`. It lists the request fields to remove before retrying, and it names only fields from your own request. It is present exactly when `reason` is `variant_fields_present`, and in that case it is never null or empty. Drop those fields and send the request again with the token. A corrected re-send inside the token's five-minute window can still redeem.